**Up to 200 epochs, zero weight decay, query parameters only**

A limit of 200 epochs and a weight decay of 0.0 are the settings used when a scANVI query model is trained as an extension of an existing reference model. In that step, training covers just the parameters specific to the query data, which is the unannotated dataset being mapped onto the reference:

```python
scanvi_query.train(max_epochs=200, plan_kwargs={"weight_decay": 0.0})
```

These values come from the scArches option of the label transfer reference in the scvi-tools skill, which ships in the bio-research plugin of Anthropic's knowledge-work-plugins GitHub repository.